Claude Platform on AWS takes IDs like `claude-opus-5-6`, the same ones the Claude API uses, rather than Bedrock-style IDs such as `global.anthropic.claude-opus-5-6`. Where the Claude API has an alias for a model, the dateless form is the one to use. For the latest models, the Claude API IDs also work on both Google Cloud offerings, Claude Models on Google Cloud (Google managed) and Claude Models on Google Cloud (Anthropic managed).